Teaching a workshop on the Model Context Protocol (MCP), Daniel gets a question from a student building a library-hold tool: what happens, in order, when the tool discovers halfway through that it lacks the reader's pickup branch?

In the MCP 2026-07-28 specification, the answer is the Multi Round-Trip Requests (MRTR) flow, which has four steps:

1. The client sends the initial request with the parameters needed for the operation, here the book to hold.
2. The server determines that it needs more information and responds asking for it.
3. The client gathers that information from the user or other sources, then retries the original request with the information included.
4. The server, now having enough to complete the operation, responds with the final result.

The server's question in step 2 is itself the response to the first request, so the hold is completed only on the retry.